**Q: Can I just use `https://example.com` as my MCP client's ID? Or plain http while I'm getting started?**

Neither works. When an MCP client registers through Client ID Metadata Documents, its `client_id` is a URL pointing to a JSON file of client metadata, and the MCP authorization specification (version 2026-07-28) sets firm rules for it. The client MUST host the document at an HTTPS URL, and the `client_id` URL MUST use the "https" scheme and contain a path component. A bare domain has no path, and an http address has the wrong scheme. A valid form is:

```
https://example.com/client.json
```